A startup checklist for a fresh context window gives Claude fixed first steps when it resumes a multi-window task. Being prescriptive is recommended, and these three lines are examples:

```text
Call pwd; you can only read and write files in this directory.
Review progress.txt, tests.json, and the git logs.
Manually run through a fundamental integration test before moving on to implementing new features.
```

Here `progress.txt` is a freeform notes file and `tests.json` is a structured record of tests, both kept from earlier windows.